**How to review a written patch from the Claude Security plugin**

The Claude Security plugin for Claude Code delivers suggested fixes as patch files that you review and apply when you choose. For a finding such as `F1`, the patch is `F1.patch` and its note is `F1.md`, both in `<report dir>/patches/`.

1. **Open the note.** For a written patch it carries the trust label (verified by a panel of agents), the summary, the claims made about the change, the diffstat, the tests run, the `git apply --check` outcome and how to apply the patch.

2. **Read the diffstat.** This is the per-file summary of the change. A renamed file appears as `old => new`. A change to a file's permissions is named beside its path. A binary file's size is given as `(binary)`.

3. **Look at the apply check.** The script `patch_artifacts.py` validates every written patch against your repository with `git apply --check`, read-only, and records the result. A patch that no longer applies cleanly is reported and kept, never dropped. It was built against the recorded revision, and your working tree may simply have moved since then.

4. **Copy the apply command.** The report path in it is shell-quoted, so the command stays pasteable when a parent directory's name contains a space.

While you review, the patch files are guarded against an accidental commit. When the report directory lacks a `.gitignore`, `patch_artifacts.py` adds one with this content:

```
*
```

With that file in place, a stray `git add` never sweeps a suggested patch into a commit.